**Questions about missing or shortened content in Cowork monitoring events**

These answers cover Cowork's OpenTelemetry export on Team and Enterprise plans. Content capture is the configuration that decides what content events carry in addition to metadata.

**Why does `response` say `<REDACTED>`?**
In an `assistant_response` event (Claude desktop app 1.17377 or later), that literal string means model response capture is disabled. By default, responses are captured when content capture includes `assistantResponses`, and also whenever user prompts are captured.

**Why is a long response cut off, and where is the thinking?**
The `response` attribute is truncated to 60 KB. It records text output only, so thinking content never appears in it.

**Claude sent a message during a task. Why is there no event for it?**
Claude can write to the user through a message tool, for example to show a code snippet mid-task. That message gets a separate `assistant_response` event only if model response text is captured, and only on Claude Desktop 18.19841.0 or later. The event holds the text in `response`, and its `tool_use_id` equals the one on the call's `tool_result` event.

**Why are tool arguments incomplete?**
The `tool_input` attribute of `tool_result` is a JSON serialization of the arguments. Any single string longer than 512 characters is truncated, and the full string stops at roughly 4K characters. This applies to every tool, including MCP tools, and content capture controls whether inputs are sent.

**Why can't I see a connector's name?**
`tool_name` shows `mcp_tool` for MCP server tools, except one that replaces a built-in tool such as `Bash` and takes its name. Look for `mcp_server_name` and `mcp_tool_name` in the `tool_parameters` JSON string. Without `toolDetails` in content capture, that attribute can be absent.